**Stopping unattended merges on an auto-merge repository**

A change can reach your branch without anyone acting if GitHub auto-merge or a merge queue is in use and the approval policy asks for no person. To have one person other than the authors approve every path, give your enforced Claude Approvals policy a rule like the one below, and require the **Claude Approvals** check in GitHub. Here `paths: ["**"]` covers all files and `"!pr/authors"` excludes the pull request's known authors.

```yaml
# .claude/approvals.yml
version: 1
rules:
  - purpose: "A change takes one person who isn't an author."
    paths: ["**"]
    nested: inherit
    verdict:
      claude: comments
      seats: [{ count: 1, from: [humans, "!pr/authors"] }]
    advisory: [claude/code_review]
```

A machine user (an account that a script or agent drives) can still fill a `humans` seat. An organization rule needs `nested: inherit` beforehand, or your rule can replace it.